One deployment, in self-hosted Claude Managed Agents, means one or more servers together with their database and your sandboxes. Inside your network there are three connections. Applications call the server, using the SDK or the `ant` CLI. Workers, the programs that run agent tools, poll the server for work. The server writes its data to the database. Each model call goes from the server to the inference provider that you configure, and the default provider is the Claude API.